**Does leaving the Office add-in cancel a Bedrock or Vertex AI sign-in?**

A Vertex AI, Amazon Bedrock or Foundry sign-in is not revoked with its provider when a user signs out of Claude for M365. The same is true of a gateway token, an API key, the tokens for connectors, and the tokens held by Microsoft's sign-in library. The Claude account sign-in, which the add-in asks Anthropic to revoke, is the sole credential for which signing out triggers a revocation request to the issuing service.